"Scaling development with remote agents: Best practices and deep dive with Augment Code" is a webinar that Augment Code and Anthropic offer on demand. The two companies present it as a technical deep dive into how remote agents, meaning AI agents that run in the cloud, are transforming software development. Its featured speakers are Cal Rueb, Member of Technical Staff at Anthropic, and Lior Neumann, Member of Technical Staff at Augment Code.